Membership on the UTC day of the usage decides whether tokens count toward an RBAC group in the legacy Claude Enterprise report `GET /v1/organizations/analytics/usage_report`. When several groups are listed, belonging to any one of them on that day is enough, while usage lacking group attribution is always left out. A group can be named by its bare UUID or by its tagged ID (`rbac_group_...`), and either form goes in the `rbac_group_ids[]` filter. `GROUP_UUID` below stands for a bare UUID.

```http
GET /v1/organizations/analytics/usage_report?starting_at=2026-03-01T00:00:00Z&rbac_group_ids[]=GROUP_UUID
```